A department head must introduce two new hires at a faculty retreat. One studies how cells work, and the other builds instruments. He is tempted to describe both by the same yardstick, but it flatters one and shortchanges the other.

The Optimization Function Selection skill, part of the bio-research plugin in Anthropic's anthropics/knowledge-work-plugins repository, addresses this with its core principle: "Pick the right optimization function." It means that different types of projects should be evaluated by different metrics.

Behind the principle is the skill's key insight, that "value is in the eye of a belief system." For that reason the skill says the value creation framework, meaning the terms on which the work is to be judged, must be explicitly stated and led with. Applied here, the department head would open each introduction by naming the standard that fits that scientist's work.